Ahead of a product launch, a developer needs the actual per-minute numbers that apply to their organization on the Claude API: the maximum requests per minute and the maximum tokens per minute. Those figures depend on the organization's usage tier, so the developer looks them up in the Claude Console. The place to open is the Rate limits page at `https://platform.claude.com/spending/rate-limits`.